**Q: I'm only a sub-investigator, but I gather that a protocol from Anthropic's clinical-trial-protocol skill would still have me filling in financial disclosure paperwork. True?**

True. The conflict of interest policy in the clinical-trial-protocol skill, from the anthropics/healthcare repository, says all investigators and sub-investigators disclose financial interests. The policy follows 21 CFR Part 54, Financial Disclosure by Clinical Investigators.

The process runs through the sponsor. Investigators complete a financial disclosure form annually and at study completion, and they submit it to the sponsor. The sponsor maintains the disclosure records and submits them to the FDA with the marketing application. The skill puts this in Section 10.12, Conflict of Interest Policy, of the preliminary protocol it generates.